Attack path discovery is a feature of Rubrik Code Guardian, the Claude-powered AI code security service. It shows a team where separate weaknesses join into a real route to its systems. Rubrik's Claude Marketplace listing contrasts this with the alternative it is meant to replace, which is a long list of isolated flaws with no view of how they combine.